# Reference: The `smb-onboard` Connector Priority Matrix

In Anthropic's Small Business plugin, a connector links Claude to a tool the business uses. The onboarding checklist of the `smb-onboard` skill contains a connector priority matrix that takes the owner's stated primary headache and returns two categories of tool to link first, along with a prove-value recipe, which is a first real run that demonstrates the plugin's use.

| Primary headache | First category | Second category | Prove-value recipe |
|---|---|---|---|
| Cash flow / invoicing | Accounting ledger | Payments or point of sale | `cash-flow-snapshot` |
| Customer follow-up | CRM | Mail | `lead-triage` |
| Hiring / job posts | Mail | Calendar | `job-post-builder` |
| Staying organized | Desktop (folder setup) | Mail | Desktop folder structure demo |
| Scheduling overload | Calendar | Mail | `business-pulse` |
| Selling online / stock | Storefront or point of sale (holds orders and stock) | Accounting ledger | `inventory-planner` |
| General / unsure | Mail | Accounting ledger | `cash-flow-snapshot` |

The checklist describes `lead-triage` as the growth quick-win, which ranks who to call back first.

Every cell names a category and no vendor. Following its `shared/connector-neutrality.md` file, the plugin never recommends a vendor inside a category; it asks what the owner already uses and connects that.

Customer follow-up alone has an optional third category, lead data and enrichment, which supplies company size and industry when leads in the CRM carry no company record. It is metered in credits per row, so it is never the first ask and is never named by vendor in the checklist. An owner who already has such a tool gets it connected after the CRM, and `lead-triage` uses it. Without one, the recipe still runs.